**Troubleshooting file and address refusals in the browser toolset**

These entries apply to drivers for `browser_toolset_20260801` in the Anthropic TypeScript SDK's beta helpers.

**Uploads are unavailable.** Enabling `file_upload` takes a `configs` entry, a `confirm` approval function, a `filePolicy`, and an implementation of `file_upload` in your driver class (`MyBrowser` here):

```ts
const browser = new MyBrowser(backend, {
  configs: { file_upload: { enabled: true } },
  confirm,
  filePolicy: new BetaNodeFilePolicy({
    uploadRoots: ['/task/uploads'],
    uploadDocumentIds: ['file_011CNha8iCJcU1wXNR6q4V8w'],
    downloadDir: '/task/downloads',
  }),
});
```

The model may attach the Files API documents listed in `uploadDocumentIds`.

**A path upload is refused.** Confirm that the root was created beforehand, as a missing root grants nothing. Then inspect symlinks, which must be relative and remain inside their root. Do not fix this by letting one of the model's tools write into the roots: the check runs a single time, before the driver opens the file.

**Downloads do not land in `downloadDir`.** That option relocates nothing. It bounds which paths the model may see, and only with `exposeDownloadPaths: true`. Configure the driver itself to use one dedicated download directory, outside all upload roots and unreachable by the model's other tools. Pass real paths rather than symlinks, because `BetaNodeFilePolicy` compares `downloadDir` with the roots as written, ignoring letter case.

**`navigate` to `localhost:3000` is blocked.** The example `BetaURLPolicy` adds `https://` only when it finds no scheme:

```ts
const withScheme = /^[a-z][a-z0-9+.-]*:/i.test(url) ? url : `https://${url}`;
```

It takes `localhost:` for a scheme, and it throws `ToolError` unless the protocol is `http:` or `https:` and the host is allowed or a subdomain of an allowed host. It also rejects whitespace and control characters, so `' file:'` cannot slip through, and a `new URL()` parse error refuses as well. The example is not production grade; a real policy parses as a browser does and handles the many spellings of a host or IP address.